The founder of a three-person startup has Claude Code handling incoming bug reports around the clock. Spending is higher than she would like, and she has only an hour to make changes. Which settings should she look at first?

According to the Claude Code article "Loop engineering: Getting started with loops," the choices of model and effort level are among the biggest levers on what a loop costs. A loop, in the Claude Code team's definition, is agents repeating cycles of work until a stop condition is met. So she can begin by checking which model and which effort level her loop uses. For proactive loops like hers, which run on an event or schedule with no human in real time, the article suggests routing routines to smaller, faster models and using the most capable model for judgment calls.